A data analyst notices that her sandbox connection stayed alive after the host application restarted its helper process, yet the next morning she had to sign in again. Both observations follow from how mcp-server-fhir, the experimental FHIR connector in the anthropics/healthcare repository, stores credentials.

The connection, meaning the base URL plus the access token, is cached to `os.tmpdir()` with file mode 0600 and an ownership check. Its time to live is at most 1 hour. This cache lets the connection survive the host respawning the stdio subprocess.

The refresh token is handled differently. It is held in memory only and is not persisted, since the server uses no OS keyring. As a result, a fresh SMART login is needed once per session or host where the access token has expired, which explains her morning sign-in.